**Q: Where can I tag a Claude Managed Agents agent with our team name, note what it's for, and give it knowledge of our domain?**

Each need has its own optional field in Claude Managed Agents (beta, header `managed-agents-2026-04-01`). Put the team tag in `metadata`, which accepts arbitrary key-value pairs for your own tracking. Write the purpose in `description`, a statement of what the agent does. Domain knowledge goes in `skills`, which attaches Skills that supply domain-specific context with progressive disclosure. In the C# and Go SDKs the names are `Metadata`, `Description` and `Skills`. Leave them unset and the create response returns `{}` for `metadata`, `null` for `description` and `[]` for `skills`. Of these three, `skills` is the one a single session can override. Amazon Bedrock handles some agent setup differently.